**Q: I remember that setting `CLAUDE_CODE_AUTO_COMPACT_WINDOW` makes Claude Code ignore a subagent's `autoCompactWindow`. Still true?**

That was the behavior before Claude Code v2.1.312: while the environment variable set the window, the `autoCompactWindow` frontmatter field had no effect.

From v2.1.312, both settings count. When you set the variable and the field together, the subagent compares three numbers and uses the lowest:

* the `autoCompactWindow` value in its frontmatter
* the model's context window
* the window that `CLAUDE_CODE_AUTO_COMPACT_WINDOW` sets

For example, a subagent with `autoCompactWindow: 200000` uses 200,000 tokens when the other two limits are larger. If the variable sets a smaller window than 200,000 and that window is also below the model's context window, the variable's window applies.